Two developers at a wholesale bakery supplier disagree. One is connecting Claude to a delivery-notes service with eight operations. The other is wrapping the accounting platform, which has a couple of hundred. They want to know whether both should be laid out the same way.

They shouldn't, according to the `build-mcp-server` skill in Anthropic's mcp-server-dev plugin. When designing a Model Context Protocol (MCP) server, the skill asks how many distinct actions it exposes, and that count determines the tool-design pattern. Under about 15 actions, it calls for one tool per action, each with a tight description and schema. For dozens to hundreds of actions, as when wrapping a large API surface, it calls for the search + execute pattern. The split matters because tool schemas land directly in Claude's context window. The delivery-notes server gets eight tools, and the accounting server uses search + execute.